`/scaffold-commerce-agent`, in the commerce-builder plugin, describes how a commerce agent handles credentials and ordered flows. The backend authenticates to each system with either a service credential or a user token that the gateway exchanges; the host resolves that credential from the session, and the backend attaches it server-side. A flow with a fixed step order, such as verify, then credit check, then submit, keeps its state in the backend, which refuses a call made out of order. A guest who signs in starts a new session.